`JwtSource`, from the Python `spiffe` package (`pip install spiffe`), connects to the Idira Secure Workload Access (SWA) Agent socket given in `SPIFFE_ENDPOINT_SOCKET`. Its `fetch_svid` method takes `audience` as a set of strings and returns an object whose `token` attribute is the JWT-SVID identity token. Wrapped in a function, it serves as the token provider that the Anthropic Python SDK uses for Workload Identity Federation with the Claude API.

```python
from spiffe import JwtSource

AUDIENCE = "https://api.anthropic.com"
jwt_source = JwtSource()

def fetch_jwt_svid() -> str:
    svid = jwt_source.fetch_svid(audience={AUDIENCE})
    return svid.token
```